`$agent->id` is the value to keep after creating an agent with the Anthropic PHP SDK. Agents in Claude Managed Agents are persistent, so the ID returned by `$client->beta->agents->create` keeps pointing at the same agent after the script that created it has finished. Store it, then pass it as the `agent` argument of each later `$client->beta->sessions->create` call.

```php
// Once
$agent = $client->beta->agents->create(
    name: 'Coding Assistant',
    model: 'claude-opus-5-6',
    system: 'You are a helpful coding assistant.',
);
$agentId = $agent->id; // store this value

// For every session
$session = $client->beta->sessions->create(
    agent: $agentId,
    environmentID: $environment->id,
);
```